**Hiding a throwaway reply makes the moving quote cost more**

A moving company's quoting assistant sends room photos to a slow volume estimator through async tools on the Claude Messages API. To keep the history neat, the developer strips out Claude responses that customers don't need to see. Cache hits then drop whenever an estimate comes back.

The estimate arrives as a late result, the outcome of a call delivered after the conversation has moved on. A late result goes at the end of `messages`, so with prompt caching it usually changes nothing that is already cached. There are exceptions. After a response that the developer leaves out, or after an empty response, a late result can invalidate the cache from the previous result on. The stripping step creates one of those cases, so the developer hides such replies in the interface and keeps them in `messages`.